# Case study: the subagent that looked lost

A developer ran a research job on version 0.2.60 of the Claude Agent SDK for TypeScript. The main agent delegated work to subagents, agents started to handle parts of the job, and four things were hard to see. Upgrading to 0.2.75 supplied an answer for most of them.

First, the progress display showed numbers without saying what a subagent was doing. The developer enabled `agentProgressSummaries`, an option added in 0.2.72. It produces periodic AI-generated summaries for running foreground and background subagents, emitted in the `summary` field of `task_progress` events.

Second, the hook log mixed every agent's events together. A handler for `TaskCompleted` was already in place, since 0.2.33 had added that hook event and `TeammateIdle`, with the `TaskCompletedHookInput` and `TeammateIdleHookInput` types. Attribution was the missing piece, and 0.2.69 had added it to hook events: `agent_id` for subagents, and `agent_type` for subagents and `--agent`.

Third, the job sometimes resumed an agent that was still working. Version 0.2.75 added a status for this to `AgentToolOutput`. When `Agent({resume})` targets a still-running agent, the status returned is `queued_to_running`, and the developer added a branch for it.

Fourth, failed runs reported only "process exited with code 1". Release 0.2.75 replaced that generic message with the actual error text whenever the Claude Code subprocess returns an error result. The developer also noticed a field that needed no upgrade: `stop_reason`, present on `SDKResultSuccess` and `SDKResultError` since 0.2.31, indicates why the model stopped generating, and it went into the log too.